A C# recycling-depot app answers which bin a material belongs in. Its developer has the lookup method and now needs to tell Claude that it takes one mandatory value, the material name.

In the documented pattern for the C# SDK's beta tool runner, that schema is written out by hand. It sits in the `Definition` of the `BetaRunnableTool`, which is a `BetaTool` with `Name`, `Description` and `InputSchema`. `Properties` is a `Dictionary<string, JsonElement>` holding one entry per parameter, each built with `JsonSerializer.SerializeToElement` from an anonymous object. Mandatory parameters are named in `Required`.

```csharp
Definition = new BetaTool
{
    Name = "find_bin",
    Description = "Find the bin for a material.",
    InputSchema = new InputSchema
    {
        Properties = new Dictionary<string, JsonElement>
        {
            ["material"] = JsonSerializer.SerializeToElement(
                new { type = "string", description = "The material to recycle" }
            ),
        },
        Required = ["material"],
    },
},
```

The enclosing `BetaRunnableTool` also has its own `Name`, set to the same value, and a `Run` delegate.